**Q: I want Claude to return JSON through tool use. My plan is to pass several tools and let it choose. Does that match the recommended setup?**

Not quite. The Claude documentation used in the Claude Cookbook guide "Retrieval augmented generation" (July 2, 2024) gave three points for getting JSON output through tool use. Provide a single tool rather than several. Set `tool_choice` explicitly to instruct the model to use that tool. Write the tool's name and description from the model's perspective, because the model is the one passing the input to the tool. In the guide's recorded evaluation, an answer from Claude 3 Haiku that discussed tools in the plural and never mentioned `tool_choice` was marked incorrect by the judge, Claude 3.5 Sonnet.